**Get Review Item URL on Google Cloud (Anthropic managed)**

`claude.googleapis.com` is the host for Get Review Item on Google Cloud (Anthropic managed). The endpoint belongs to the Claude API's beta Compliance API and returns a message that Anthropic flagged for your organization to review. Its address is:

```bash
https://claude.googleapis.com/v1/projects/$ANTHROPIC_GOOGLE_CLOUD_PROJECT/locations/global/claudeOrganization/invoke/v1/compliance/review/items/$ITEM_ID
```

The project comes from `$ANTHROPIC_GOOGLE_CLOUD_PROJECT`, and the location segment is `global`. After `claudeOrganization/invoke`, the URL continues with the same `/v1/compliance/review/items/$ITEM_ID` path that the direct Anthropic API uses.